**`allowedTools` and `disallowedTools` in the Claude Agent SDK**

`allowedTools` and `disallowedTools` are the TypeScript options of the Claude Agent SDK that hold allow rules and deny rules. The Python SDK spells the same pair `allowed_tools` and `disallowed_tools`. An entry in the allow option approves certain tool calls in advance, and an entry in the deny option blocks tool calls. Each option takes a list of rule strings, as in this TypeScript example:

```typescript
const options = {
  allowedTools: ["Read", "Grep"],
  disallowedTools: ["Bash"]
};
```